A plain name or GUID fails to match an AD FS relying-party trust when Claude Desktop on third-party (3P) uses it as the access-token audience. The cause is that any value lacking a scheme goes out as `https://<value>`. The fix is to give the trust an identifier of the form `https://…` or `urn:…`, then enter that identifier in the app's configuration. It belongs in `resource`, the access-token-mode attribute of the `inferenceIdpOidc` object, available since version 2.7032.0.